An `OrganizationId` supplied by another company changes who does what in an Enterprise Frontier Safeguards (EFS) customer-held S3 bucket setup. That company registers the bucket and presses "Test setup"; the customer does neither. Before deploying the CloudFormation stack, the customer sends the company three values: the AWS account ID, the bucket name and the AWS region. The customer also appends its user profile ID, which that company has, to the end of the deploy command:

```bash
UserProfileId=<user profile ID>
```

Afterwards, the customer reports that the deploy is done.